**Q: I opened the CLAUDE.md in anthropics/claude-agent-sdk-typescript expecting build and style notes. What is it actually for?**

That file is guidance for Claude Code and other coding agents working in the anthropics/claude-agent-sdk-typescript GitHub repository, and its subject is security hardening for GitHub Actions. It explains the three protections that apply to workflow jobs calling Claude: an egress-firewall runner, a network allow list and auto permission mode. The file also describes the check in `.github/workflows/workflow-hardening.yml` and how exemptions from the protections are recorded. It closes with two general rules for workflows: keep each `permissions:` block minimal, and never print tokens or environment variables in workflow logs.